Claude Code sets `CLAUDE_PROJECT_DIR` for the local stdio Model Context Protocol (MCP) servers it spawns, but its own environment doesn't contain the variable. That affects `${VAR}` expansion in a server's `command` or `args`. Plugin-provided MCP configurations are unaffected, since `${CLAUDE_PROJECT_DIR}` is substituted there directly. For a project-scoped entry in `.mcp.json`, or an entry with local or user scope in `~/.claude.json`, the reference must carry a default, for example:

```
${CLAUDE_PROJECT_DIR:-.}
```